**I figured automatic caching would need something like `type: "auto"`. What value selects it in the Claude API?**

No special value is involved. Automatic and manual prompt caching both use `cache_control: { type: "ephemeral" }`. The mode is decided by where you put the field.

At the top level of the `client.messages.create` request, it means automatic caching, and the API caches the last cacheable block. On a specific content block, it means manual caching, and you have chosen the spot yourself.

```typescript
// Automatic: a sibling of model, max_tokens, system, messages
cache_control: { type: "ephemeral" },

// Manual: inside one block of the system array
system: [{ type: "text", text: "You are an expert on this large document...", cache_control: { type: "ephemeral" } }],
```

To get the recommended automatic behavior in the TypeScript SDK, use the top-level placement.